**My work spans a frontend folder and a backend folder. With the Claude Code CLI I used `--add-dir`. How do I give Claude more than one location in Claude Desktop?**

The Code tab in Claude Desktop has an equivalent of `--add-dir`, and the form it takes depends on where the session runs.

In a local session, which runs on your own machine, you add folders to the session. SSH sessions work the same way. In a cloud session, you select several repositories instead, since cloud sessions work from repositories in place of a project folder. For your setup, a local or SSH session would start in one folder with the other added, and a cloud session would have both repositories selected if the two parts live in separate ones.